**Q: Behind our TLS-inspecting proxy, the Claude Code self-hosted runner exits with `RegisterRunner failed:` and `self signed certificate in certificate chain`. What do I set, and does one setting cover everything?**

The runner doesn't trust the certificate authority (CA) behind the certificate it received, which happens behind a TLS-inspecting proxy. Set `NODE_EXTRA_CA_CERTS` in the runner's environment to a PEM file containing the proxy's root CA. Sessions inherit the variable, so you don't set it again for them.

It doesn't cover everything, though. Git doesn't read `NODE_EXTRA_CA_CERTS`, so for clones that go through that proxy you also need to set `GIT_SSL_CAINFO`. The TLS error text can differ from the one you quoted. Self-hosted environments are in public beta on Team and Enterprise plans.